Cache pricing for Claude Sonnet 5.6 separates writing tokens to the prompt cache from reading them back. All figures are per million tokens (MTok).

| Operation | Price |
| :---- | :---- |
| 5-minute cache write | $2.50 / MTok |
| 1-hour cache write | $4 / MTok |
| Cache read | $0.10 / MTok |

The read price equals 5% of this model's $2 / MTok base input price. Other Claude models may use a different percentage.